**Following one domain entry in a Claude Tag Bundle**

To see everything that happened to a domain entry, take its `id` from the Claude Tag Bundle and look for that value in `rule_id`. The Activity Feed treats a domain entry as a proxy rule, and `injected_credential_id` stays unset on its events. Expect `ccr_agent_proxy_rule_created` for the addition, `ccr_agent_proxy_rule_updated` for an edit and `ccr_agent_proxy_rule_deleted` for the deletion.